Phase 2a of the Canopy build plan, Infrastructure, defines the AWS resources for the Canopy project management app as an AWS CDK stack. The stack contains a DynamoDB table in a single-table design with GSIs (global secondary indexes), Lambda, an API Gateway HTTP API, an S3 bucket and CloudFront. CDK tests come in two kinds, snapshot tests and fine-grained assertion tests. The phase is verified with:

```bash
cd infrastructure && npm test && npx cdk synth
```

The plan is part of Anthropic's archived repository anthropics/riv2025-long-horizon-coding-agent-demo.